Who can close the sessions of a Claude Enterprise organization's primary owner? Within that organization, only the primary owner, using their own claude.ai account settings. Other owners can't do it on the Members page, and no key can do it over the Admin API. The protection follows the role in the organization making the request, so being primary owner elsewhere gives no exemption. A call to the beta `POST /v1/organizations/users/{user_id}/sign_out` that targets the organization's own primary owner fails with 400 and the code `cannot_sign_out_primary_owner`.